**On call, Claude Tag API request returning a bare 404. What order do I debug in?**

For this beta API (Claude Enterprise only), go in this order:

1. If the request sets up a Slack channel, check the channel setup conditions first.
2. List your workspaces with the same key and headers and no filter. That request names no resource, so its status isolates the cause.
3. Read the result:
   - **`200`:** An ID in the failed request's path, body or query needs correcting.
   - **`404`:** The header `anthropic-beta: experimental-claude-tag-2026-10-21` is missing, or the API isn't enabled for your organization.
   - **Anything else:** Fix that error before returning to the original request.